Managing a channel's permissions in the Zoom Video Management API involves four operations. Listing is `listChannelPermissions` (GET), creating is `createChannelPermissions` (POST), updating is `updateChannelPermissions` (PATCH), and deleting is `DeleteChannelPermissions` (DELETE), the only one of the four IDs that starts with a capital letter. The partner-built Zoom plugin for Claude records all of them at a single path, `/video_management/channels/{channelId}/permissions`.